**One Skill, three Claude models: same pass criteria for each?**

*Writing a test plan for an Agent Skill. Can I copy one checklist row three times?*

Give each model its own question, because a Skill's effectiveness depends on the model underneath it.

- **Claude Haiku** is the fast, economical model. Check whether the Skill provides enough guidance.
- **Claude Sonnet** is the balanced model. Check whether the Skill is clear and efficient.
- **Claude Opus** is the model with powerful reasoning. Check whether the Skill avoids over-explaining.

The first and last checks pull in opposite directions: the Haiku test looks for too little detail, while the Opus test looks for too much. When the Skill will run on all three, aim for instructions that work well with each.